The team behind a hotel booking assistant already collects traces from its C# backend. One engineer wants the Claude API calls included and keeps searching `AnthropicClient` for a property that accepts the tracing object the app has built.

No such property exists. The Anthropic C# SDK has no tracer-provider option. A tracer provider is the OpenTelemetry object that collects spans, and in C# it subscribes to them by source name. The SDK's spans go to every tracer provider that adds `com.anthropic.sdk.csharp*` with `AddSource`. The change therefore belongs in the provider's builder:

```csharp
using var tracerProvider = Sdk.CreateTracerProviderBuilder()
    .AddSource("com.anthropic.sdk.csharp*")
    .AddConsoleExporter()
    .Build();

AnthropicClient client = new();
```

The client is never handed the provider. If the booking app builds two providers and both add that source name, both receive the SDK's spans.